# Migration note: leaving the tool runner to use Claude's async tools

An application that uses the tool runner of a Claude SDK can't adopt async tools in place, because the tool runner doesn't support them. Async tools run a slow call in the background and report its outcome later, on models that support the feature. The migration replaces the runner with a loop that calls the Messages API itself.

**What the new loop owns**

1. Running slow tools in the background.
2. Answering wait calls, which are Claude's calls to the wait tool.
3. Sending late results, the final results that follow an earlier running result.
4. Ending any call that the loop stops.

**What to have ready.** Anthropic's example program needs the latest version of the SDK and a credential that the SDK can find. On your own computer, signing in with the CLI gives you one. The C# version of the program also needs .NET 9 or later.

**What changes in the Python file.** The example takes its annotations from `anthropic.types`, and it adds the wait tool after the custom tools:

```python
from anthropic.types import (
    ContentBlock,
    MessageParam,
    ToolResultBlockParam,
    ToolUnionParam,
)

MAX_WAIT_SECONDS = 600

tools: list[ToolUnionParam] = [
    {
        "name": "list_packages",
        "description": "List the packages in the repository.",
        "input_schema": {"type": "object", "properties": {}},
    },
    {"type": "wait_20261101", "name": "wait", "max_wait_seconds": MAX_WAIT_SECONDS},
]
```

This listing is shortened to one custom tool. `ToolUnionParam` covers both kinds of entry, so a single list carries them. The wait entry has three keys: the type `wait_20261101`, the name `wait`, and `max_wait_seconds`, set to 600 here. Results that the loop builds are annotated as `ToolResultBlockParam`.